History edits can go unnoticed until the model ID changes. On Claude Haiku 4.5, Sonnet 4, Sonnet 4.5, Sonnet 4.6 and Sonnet 5, the Messages API doesn't verify that the content ahead of a returned thinking block is unchanged. On Claude Haiku 5.5 and Sonnet 5.5, a request with edited turns might be accepted. Claude Sonnet 5.6 performs that verification, known as the prefix check, so identical code can fail there. The preparation to finish before switching is making every conversation append-only, with no changes to earlier turns.